**I opened the changelog that ships with the Zoom iOS Meeting SDK hoping to see what changed, and as far as I can tell it just sends me somewhere else. Is that all it does? How should my team track changes?**

That matches what the Zoom plugin reports. The plugin is a partner-built Claude plugin for Zoom integrations in Anthropic's knowledge-work-plugins repository, and its iOS Meeting SDK versioning reference says that the package's changelog file only links externally. The local package it observed was `v6.7.5.33005`.

Its advice is to "keep your own integration delta notes per release." In plain terms, for each SDK release you adopt, write down what changed for your integration. The results of the reference's upgrade checks fit naturally in those notes: whether category and protocol methods are still available, and how background and audio interruption flows behaved on re-test.